A birdwatching app for iPhone writes short sighting notes with Apple's on-device model. Its developer wants Claude for longer trip reports but dreads maintaining a second networking layer with different request and response types.

Anthropic released a Swift package in beta on June 9, 2026 for this arrangement. It added Claude to Apple's Foundation Models framework as a server-side `LanguageModel`, the framework's type for a model. The app could then call Claude through `LanguageModelSession`, the same API that it already used for Apple's on-device model.

The package covered iOS 27, macOS 27, visionOS 27 and watchOS 27 (beta). The developer can keep quick notes on the on-device model and send trip reports to Claude, with both paths written against `LanguageModelSession`. Claude is the server-side option of the two, and the package was a beta release.